Reviewing a pull request for a garden-layout planner, a teammate flags that the request to Claude Opus 5.6 says nothing about reasoning and asks whether reasoning is therefore off. It is not. On Opus 5 and later and Sonnet 5 and later, leaving the `thinking` parameter out of a Claude API request entirely gives adaptive thinking, the same mode as `thinking={"type": "adaptive"}`. This Python SDK call uses it:

```python
with client.messages.stream(
    model="claude-opus-5-6",
    max_tokens=64000,
    messages=[{"role": "user", "content": "Plan a 4x8 raised vegetable bed"}]
) as stream:
    for text in stream.text_stream:
        print(text, end="", flush=True)
```

The default by omission applies to Opus 5+ and Sonnet 5+. For Opus 4.6 or Sonnet 4.6, the planner should set `thinking={"type": "adaptive"}` explicitly.